The Claude apps gateway is a self-hosted service that runs in an organization's Google Cloud project, positioned between Claude Code and Claude on Google Cloud. It ships in the same `claude` binary that developers already use. Developers sign in through the organization's identity provider (IdP), such as Google Workspace, so every request carries a verified identity.